**Q: For an environment variable credential in a Claude API vault, how do I control whether the secret gets filled into headers or into the request body?**

Set `injection_location` in the `auth` object when calling the beta Update a Credential endpoint (`POST /v1/vaults/{vault_id}/credentials/{credential_id}`). It has two optional booleans that describe where the placeholder is replaced with the secret. With `body`, substitution happens when the placeholder appears in the request body. With `header`, substitution happens when the placeholder appears in a request header value.

The following body turns on header substitution and turns off body substitution:

```json
{
  "auth": {
    "type": "environment_variable",
    "injection_location": {
      "header": true,
      "body": false
    }
  }
}
```